Grace's colleagues ask her research agent a question, read the answer, and return after lunch with "now compare that with last year." To make this work, she has been pasting earlier answers into each new prompt.

What she needs is a long-running or hybrid session, patterns 2 and 3 among the Claude Agent SDK's hosting patterns. In these, a process either holds conversation state across turns or rehydrates it (reloads it from storage). The HTTP server in the Claude Cookbook's "Hosting your agent" notebook, `server.py` (Python), implements this with `resume=` plus a volume mounted at `/data`, where sessions are written.

Grace posts each turn to `/sessions/{id}/messages`. Tier 1b (Docker running the server), tier 2 (Modal) and tier 3 (Kubernetes) all serve this shape. They differ only in who keeps the process alive and how callers reach it.